The Python SDK pattern for classifying feedback with structured outputs, which makes Claude's response follow a schema sent with the request, has four steps: create an `Anthropic()` client, define a Pydantic model, call `client.messages.parse()`, and read `response.parsed_output`. This version uses `claude-opus-5-6`.

```python
from pydantic import BaseModel

client = Anthropic()


class Classification(BaseModel):
    category: str
    confidence: float
    tags: list[str]
    sentiment: str


feedback_text = "Great product, but the delivery was slow."
response = client.messages.parse(
    model="claude-opus-5-6",
    max_tokens=1024,
    output_format=Classification,
    messages=[{"role": "user", "content": f"Classify this feedback: {feedback_text}"}],
)

print(response.parsed_output)
```